Each voicemail transcript at a plumbing dispatch company must become a job ticket, so the developer wants Claude to call the ticket-creation tool every time, with no option to just reply in prose. The requests also carry a reasoning budget, `thinking={"type": "enabled", "budget_tokens": 10000}`, and the Claude API returns an error.

Requiring a tool call is forced tool use, and the budget setting is extended thinking. Together they produce an error.

Adaptive thinking, which uses `thinking={"type": "adaptive"}` and sets depth with `output_config.effort`, has no single rule for this: what forced tool use does depends on the model. The developer therefore can't assume that migrating removes the error, and should confirm the behavior of the specific target model on sample requests before moving traffic. On Claude Haiku 4.5 and Claude Opus 4.5 that route isn't open, because extended thinking is their only thinking mode.